**`external_storage_id` path parameter**

`external_storage_id` is the path parameter of the Claude API's beta Delete External Storage endpoint, `DELETE /v1/organizations/external_storage/{external_storage_id}`. It is a string that holds the External Storage ID, a value that starts with `estrg_`, such as `estrg_01SDCCSbTxrXDpWc1phhtcfK`. There is one exception: through Claude Platform on AWS, storage whose `provider_config.type` is `aws` has its bucket ARN as its ID, so the ARN is what the parameter takes.